**What's my side of the wiring when the customer owns the EFS bucket?** They've created storage already. I operate the platform and want the overall shape before I touch anything.

In Enterprise Frontier Safeguards (EFS), your part centers on a workspace. You link a workspace to that one customer alone, attach the customer's bucket to it along with their key if they have one, and send that customer's traffic through it. The link is exclusive, so the workspace serves that customer and nobody else. One step is permanent: after the workspace uses the bucket, you can't delete its storage destination. Confirm beforehand that the customer has picked a bucket they plan to keep, together with any key and Anthropic's access to both.